**Reference notes: data shapes and drawing in the code map template**

The playground skill of Anthropic's Playground plugin (claude-plugins-official repository) includes a code map template for architecture diagrams. Its code pattern relies on three kinds of object.

**Nodes** represent components. Each has `id`, `label`, `subtitle`, `x`, `y`, `w`, `h`, `layer` and `color`, where `subtitle` is the file path. On screen a node is a rounded rectangle showing the title above that path.

**Connections** represent relationships. Each has `from`, `to` and `type`, and `label` is optional:

```javascript
const connections = [
  { from: 'api-client', to: 'server', type: 'data-flow', label: 'HTTP' },
  { from: 'server', to: 'db', type: 'data-flow' },
];
```

A connection is rendered as a curved bezier path with an arrow marker and styled according to its type. The template advises defining 3-5 types with distinct looks, and arrowheads come from SVG `<marker>` elements, such as a polygon inside a marker set to `orient="auto"`.

**Comments** are feedback the user attaches to a node. They are pushed onto `state.comments` with five fields: `id` from `Date.now()`, `target` from `node.id`, `targetLabel` from `node.label`, `targetFile` from `node.subtitle`, and `text` holding the user's input. Three of the five are copied from the node, which is how a comment keeps its component context.

**Drawing** happens in an `<svg>` element with dynamically generated nodes and paths:

```javascript
function renderDiagram() {
  const visibleNodes = nodes.filter(n => state.layers[n.layer]);
  // Draw connections first (under nodes), then nodes
  connections.forEach(c => drawConnection(c));
  visibleNodes.forEach(n => drawNode(n));
}
```

The `state.layers[n.layer]` check decides which nodes are visible, and the drawing order leaves connections beneath the nodes.